**Dynamic workflows (beta) on a self-hosted server**

Dynamic workflows are a beta feature of Claude Managed Agents. On a self-hosted server they are on by default, and they run agents' scripts inside your server. Since the feature is active without any action from you, make a deliberate decision about whether to keep dynamic workflows on.